**Client validation of `iss` under SEP-2468**

SEP-2468 (created 2026-03-25, Final) requires Model Context Protocol (MCP) clients to validate the issuer (`iss`) parameter in authorization responses. Validation is a MUST and has three steps:

1. Determine the expected issuer for the authorization request.
2. Compare the received `iss` value with that expected issuer.
3. Reject the authorization response if the two do not match exactly.

When issuer validation fails, the client MUST treat the response as invalid and abort the authorization flow.